**Q: We want Claude Code users to log in one particular way, through our gateway. Which settings are involved, and can they all sit in the project file?**

Two settings are involved, and their scopes differ. `forceLoginMethod` restricts login to claude.ai, Claude Console, or a cloud gateway. It can go in any settings file: user, project, local, or managed.

`forceLoginGatewayUrl` sets the gateway URL that the login screen connects to. It can only go in user settings (`~/.claude/settings.json`) or in the managed settings your organization deploys. The project file `.claude/settings.json` can therefore hold `forceLoginMethod` but not `forceLoginGatewayUrl`.